**I'm writing a tmux script that needs to know which Claude Code sessions are running. Do I have to scrape the `claude agents` screen?**

No. Claude Code 2.1.145 (May 19, 2026) added a machine-readable option:

```bash
claude agents --json
```

It lists live Claude sessions as JSON, and it was intended for scripting jobs such as tmux-resurrect integrations, status bars and session pickers.

If all you want is a nudge when a session is stuck on you, that release also changed the terminal tab title of `claude agents` to show how many sessions are awaiting input. A window you've alt-tabbed away from therefore tells you when an agent needs attention. Run `claude --version` to check whether your installed version is 2.1.145 or newer.